An infection-prevention nurse searching charts for fevers keeps pulling up notes that say "afebrile," and she also cannot decide what to do with a radiology line reading "cannot exclude" pneumonia.

Both cases fall on the `presence` axis of the clinical-note-extract skill, part of the healthcare plugin in Anthropic's anthropics/healthcare repository. That axis records whether a finding is asserted, denied or uncertain, and it takes three values. `present` is the default. Negation moves it to `absent`, with cues such as "denies", "no evidence of" and "afebrile". Hedging moves it to `possible`, with cues such as "possible", "cannot exclude", "?" and "borderline". Under this scheme the nurse's afebrile notes carry fever as `absent`, and the radiology line carries pneumonia as `possible`. The skill's own examples include "Denies chest pain." (`absent`) and "Possible pneumonia." (`possible`).